`custom_id` and `params` are the two keys of each request object in a Message Batch, an array of requests submitted for batch processing with the Anthropic Python SDK's `client.messages.batches.create()`. `custom_id` is an identifier for the request. `params` holds the same request parameters that the standard Messages API takes, such as `model`, `max_tokens` and `messages`.

```python
from anthropic import Anthropic

client = Anthropic()

client.messages.batches.create(
    requests=[
        {
            "custom_id": "my-second-request",
            "params": {
                "model": "claude-opus-5-6",
                "max_tokens": 1024,
                "messages": [{"role": "user", "content": "Hi again, friend"}],
            },
        },
    ]
)
```